Out past the breakwater, a fishing charter's logbook app loses signal while a Claude agent summarizes the day's catch. The developer's recovery code looks up what was missed and only afterwards starts listening again.

Claude Managed Agents needs the opposite order. A stream delivers only later events, so the client connects first. In the C# SDK it does so through `WithRawResponse`, since plain `StreamStreaming` doesn't connect until reading begins. The session's status comes second and the event history third.

```csharp
var events = client.Beta.Sessions.Events;
using var stream = await events.WithRawResponse.StreamStreaming(session.ID);
var status = (await client.Beta.Sessions.Retrieve(session.ID)).Status;
var history = (await events.List(session.ID)).Paginate();
```

History items carry the same `.Value` types as stream events, such as `BetaManagedAgentsAgentMessageEvent`, so the app can match them with the type patterns that it already has. These methods sit under `client.Beta` and add their beta header themselves.